The 1M token context window on Claude Opus 4.6 and Claude Sonnet 4.6 came out of beta on March 13, 2026. Requests over 200k tokens to these two models then worked automatically, at standard pricing and with no beta header. For Claude Sonnet 4.5 and Claude Sonnet 4 the window stayed in beta on that date. Anthropic also removed the dedicated 1M rate limits for all supported models that day, so an account's standard limits applied across every context length.